**Q: Async tools, Claude Managed Agents, Java. Agent setting or session setting?**

You enable them on the session, at the moment you create it. Call `.asyncTools(...)` on `SessionCreateParams.builder()` and pass a `BetaManagedAgentsSessionAsyncToolsEnabledParams`, built with no fields set. Import that class from `com.anthropic.models.beta.sessions`, the same package as `SessionCreateParams`.

```java
import com.anthropic.models.beta.sessions.BetaManagedAgentsSessionAsyncToolsEnabledParams;
import com.anthropic.models.beta.sessions.SessionCreateParams;

var session = client.beta().sessions().create(SessionCreateParams.builder()
    .agent(agent.id())
    .environmentId(environment.id())
    .asyncTools(BetaManagedAgentsSessionAsyncToolsEnabledParams.builder().build())
    .title("Quickstart session")
    .build());
```

The `agent` and `environment` variables refer to objects created beforehand with `client.beta().agents().create(...)` and `client.beta().environments().create(...)`. Managed Agents calls such as these sit under the beta namespace of the Java client, `client.beta()`.